**Q: I've handled both 404 codes on the Claude API's eligibility list download, so I figured the endpoint's own error codes were covered. Is there anything on the 5xx side I missed?**

There is one. The Download Eligibility List endpoint (`GET /v1/user_profiles/eligibility_lists/{eligibility_list_id}/content`) can return the error code `authorization_check_unavailable`, and it comes with HTTP status 503. You will find it in `error.details.error_code` in the response body, the same place as the two 404 codes, `eligibility_list_file_retired` and `eligibility_list_not_found`.

The general HTTP errors of the Claude API can also occur on this endpoint. It is a beta endpoint that needs `platform-efs-attestation-2026-11-05` in the `anthropic-beta` header, and only platforms approved by Anthropic for this can call it.